Since a skipped job counts as passing, skipping the security scan for pull requests from forks or other outside repositories would let them satisfy a required check unscanned, so the job should not be skipped for them. Base branch changes carry a related risk of a green check over a failed scan: older runs should not be re-run once the base has changed, and a new commit should be pushed when the base was force-pushed or changed with `GITHUB_TOKEN`. The CI guide for the Claude Security plugin for Claude Code sets out these rules.